Creating, updating or deleting a Zoom meeting deterministically is outside the current Zoom MCP (Model Context Protocol) tool surface, which exposes no tools for those actions, according to the `zoom-mcp` skill in the Zoom plugin for Claude. When a user needs these explicit meeting operations, often called CRUD, the skill hands the request over to the REST API. The destination inside the plugin is the `rest-api` skill.